Group creation in the Claude Enterprise Admin API, `POST /v1/organizations/rbac_groups`, accepts a `name` between 1 and 255 characters long and requires `write:rbac_groups`. The result has `source_type: "direct"`, an empty `role_ids` list and no members. A later call to the update endpoint, `POST /v1/organizations/rbac_groups/{rbac_group_id}`, cannot fill in the roles, because `name` is the only field that endpoint is able to change.